**Sample README for a Repository That Uses the Anthropic Terraform Provider**

**Purpose.** This repository holds our Claude Platform resources as Terraform code: one Claude Managed Agents environment (`anthropic_beta_environment`, the container where the agent's tools run) and one agent (`anthropic_beta_agent`). We use the Anthropic Terraform provider so that edits to these resources are reviewed, planned and applied the same way as the rest of our infrastructure.

**Stability.** The provider is in beta, and its resource types and their arguments can change during that period. The lock file is committed, which lets us pick the moment when we adopt such changes.

**Prerequisites.**

- Terraform, version 1.11 or newer.
- The `ant` CLI. `ant auth login` signs you in at a terminal and saves a profile, a named configuration file from which the provider takes your login. `ant auth status` prints your organization ID.
- An organization that has access to Claude Managed Agents. Both resources here are Managed Agents resources, so this requirement applies to them.

**Removing everything.** A bare `terraform destroy` ends in an error, because deletion protection is on unless you turn it off. Removal therefore takes two passes.

1. Put this line in both resource blocks, then run `terraform apply`:

   ```hcl
   deletion_protection = false
   ```

2. Run `terraform destroy`.

The two resources end differently. The environment is deleted, while the agent is archived.